**Doesn't `clear_at: "next_user_message"` mean I should drop the reminder from my array once the user replies? That's how I read "turn-scoped."**

It doesn't. With Claude Fable 5.2, each progress reminder that your harness sent as a turn-scoped system message (beta, `mid-conversation-system-clear-at-2026-08-21` header) stays in `messages` on all later requests, worded exactly as you sent it.

Deleting a reminder or changing its text counts as editing an earlier turn, and that invalidates the thinking blocks after it. Claude Fable 5.2 uses preserved thinking, so by default the Messages API rejects such a request, while the Message Batches API drops the invalid blocks. If your harness has a cleanup pass that tidies history between requests, make it skip these reminders.